`/ip-legal:customize`, a skill in the ip-legal plugin of Anthropic's claude-for-legal repository, gives Claude a fixed sequence for editing an IP practice profile. Claude reads the config, then lists the profile's contents in groups with a one-line summary of each current value, and asks what the user wants to change. For the chosen item it shows the current value, asks for the new one, explains what changes downstream, confirms, and writes the change to the config. The closing message begins, "Done. Your next output will reflect the change."